**Briefing for account managers: talking with a customer who holds their own bucket**

Some Enterprise Frontier Safeguards (EFS) customers of a platform built on Claude Platform have a customer-held bucket, sometimes with a key, attached to the workspace linked to their user profile. Offboarding such a customer involves three conversations.

**Before traffic moves.** Ask the customer first, because holding their own bucket makes this a required step. Explain what the move means: the workspace without EFS won't use their bucket or key, and it brings its own settings for storage, retention and Anthropic Human Review. Moving traffic detaches nothing, so the bucket and any key stay on the linked workspace. Avoid promising uninterrupted service until your team has checked how customers without EFS are served. Once the customer's approval ends, the workspace without EFS can refuse their requests too.

**Before workspaces are archived.** This applies when the user profile is going to be deleted. Your engineers first stop every request that carries the user profile ID. The customer then responds to any open Safety Cases, and both sides wait for those cases to close. The timing matters because archiving detaches the bucket, and Anthropic might not read a response sent after that.

**Around the deletion.** A customer may assume that a deleted user profile is the signal to tear down their storage. Ask them to keep the bucket, any key, and Anthropic's access to both. If they want to remove that access, talk to your Anthropic account team before they do.